**Isn't the Sentry thing in Claude Tag just an MCP server?**

*I assumed it was MCP under the hood, or maybe the same Sentry connector I already turned on in my own claude.ai account.*

It's neither of those. The Sentry connector for Claude Tag talks to Sentry by calling Sentry's HTTP API. No MCP server is involved, and it is separate from any personal connector a member has in claude.ai. An admin adds it for Claude Tag at the organization level, with a credential that belongs to Claude. Since it works against the HTTP API, pair it with the Sentry plugin from Anthropic's plugin marketplace so Claude knows how to make the calls.